**Ranking latency options for our Claude API summarizer by risk. Where does disabling thinking land?**

At the top of the risk list: among the latency levers, turning thinking off is the steepest capability trade. The speed benefit is real, since it removes the thinking tokens and so usually shortens the task. The price can be a large share of quality. It sits with the tradeoff levers, alongside effort and model choice, which exchange dollars, capability or answers for seconds. Unless your situation sets another order, try caching, streaming and trimmed input or output first. If you do test it, confirm that your Claude model accepts the setting, because some reject it, and score the result on your eval (your test set of graded tasks).